**Ticket triage: "Post-process policy search results in the C# assistant"**

**Request.** The HR assistant, written with the tool runner (beta) in Anthropic's C# SDK, should reshape the output of its `search_policies` tool after the tool returns and add `cache_control` so that prompt caching applies.

**Current setup.** `policyTool` is a `BetaRunnableTool`. Its `Definition` is a `BetaTool` that supplies `Name`, `Description` and an `InputSchema`, with `Properties` held in a `Dictionary<string, JsonElement>` and a `Required` list. The runner is created and finished in two statements:

```csharp
var runner = client.Beta.Messages.ToolRunner(
    new MessageCreateParams
    {
        Model = Model.ClaudeOpus5_6,
        MaxTokens = 1024,
        Messages = [new BetaUserMessageParam { Content = "How many vacation days carry over?" }],
    },
    [policyTool]
);

Console.WriteLine(await runner.RunUntilDoneAsync());
```

**Analysis.** The request matches the two reasons for editing tool results before they return to Claude: transforming the output, and adding metadata such as `cache_control` set to `{"type": "ephemeral"}`. The Python and TypeScript runners allow that edit in the loop. The C# runner does not currently support it, because it builds the `tool_result` block internally and provides no hook to alter the block.

**Would another language help?** Go is only a partial answer, as its runner cannot change the outer `tool_result` block either, although a Go handler can set `cache_control` on the inner blocks it returns.

**What remains possible in C#.** The tool body still decides what it returns, and it controls its error content by throwing `BetaToolError`, which the runner delivers as a `tool_result` with `is_error: true`.

**Resolution.** Move the reshaping into the tool body, add `BetaToolError` for search failures, and mark the edit of the appended result as not currently supported by the C# runner.